Reaching a manufacturing system can take seven different forms, and the order in which they are tried matters. A vendor MCP comes first and a community MCP second. Below those sit a scoped API wrapper, then a read-only database view, then a Zapier bridge, then screen automation as a last resort, and finally a scheduled export contract. Descending this list and halting at the highest option that actually works is the seven-tier access ladder of `custom-connector`, a skill in the Claude for Manufacturing plugin.